To stage changes and record them in git without writing the commit message by hand, a user of the Commit Commands plugin types a single slash command. The staging happens automatically and the resulting commit carries an AI-generated message. That command, from this Claude marketplace plugin, is `/commit`.